A systems administrator at a home-care provider is setting up an AI connection to the company's scheduling data. He remembers other setups where he had to sign in over and over, and he wonders whether he will need a separate login for looking up shifts, another for employees and another for time off.

For the Celayix plugin in the Claude marketplace, he will not. The plugin connects an LLM to the hosted Celayix MCP server, and authentication happens once. The steps are short: he generates a Celayix MCP token via the Celayix Token API, then authenticates the plugin with that token. From then on, sessions are generated automatically, and no per-tool login is required. Tools such as `read_shifts`, `read_employees` and `read_time_off_requests` work without a sign-in of their own.